**Review my download loop?**

*TypeScript, Claude Managed Agents. After the turn completes I list the session's files and download every entry. Anything missing?*

Add a check on `downloadable`. The session-scoped list holds the input files you mounted as well as the agent's outputs, so skip entries where that flag is false. Each entry also gives you `id`, `filename` and `size_bytes`:

```ts
for await (const f of client.beta.files.list({
  scope_id: session.id,
  betas: ["managed-agents-2026-04-01"],
})) {
  if (!f.downloadable) continue;
  const resp = await client.beta.files.download(f.id);
  const text = await resp.text();
  console.log(f.filename, f.size_bytes, text.length);
}
```

`download` returns a response object, and `resp.text()` is the second await that yields the content. Keep the `betas` value, since `scope_id` filtering requires that header.